An automation engineer is tired of scripting every step of a workflow that crosses several systems, and she asks when companies began trusting a model to carry such work through. Impel, which builds AI solutions for automotive dealers and OEMs, gives one answer in Anthropic's case study. Impel selected Claude Opus for the multi-step work needed across engineering and product. Chief of Staff Benjy Kest named the version that changed things: "The tipping point was Opus 4.5: it felt like the first truly agentic model we had used." He explained what agentic meant in practice: "We could hand off multistep workflows across MCPs and trust it to carry the work through without hardcoding every step." MCPs are the connections through which the model reaches other systems. Kest added that it "felt like learning how to work effectively with a coworker."